**`maxTurns` and subagent results**

`maxTurns` is a limit at which a Claude Code subagent stops. Claude Code 2.1.246 improved what happens at that point: the subagent returns its output marked as partial, together with a hint to continue it via `SendMessage`. Previously, a subagent that stopped at its `maxTurns` limit appeared to have finished.